A review screen that highlights which memories an agent has edited needs a feed of changes from a Claude Managed Agents memory store. That feed comes from polling: call the memory-versions endpoints periodically and compare the results with what was seen before. Webhooks cannot supply it, since changes to single memories trigger no delivery. The event type a developer might look for, `memory_store.updated`, intentionally does not exist.